A denied submission of a Claude plugin to the organization's library isn't permanent. On Team and Enterprise plans, the plugin's page displays the date and the reason the reviewer gave. **Publish to org** is also available again, so the member can revise the plugin and send in a new request for review.